Different operations on one job can rest on different evidence for their hours, so each picks its own rung from a four-step ladder. A current-revision routing, cited, is preferred. Failing that come recorded actuals from closed jobs, then hours derived from the confirmed geometry estimate, and finally first principles with a note on what would firm them up. Setup and run hours at the quoted quantity are added and multiplied by the labor rate, and the internal sheet records rung, path and cutting-data basis. Anthropic's Claude for Manufacturing plugin keeps this ladder in `hours-ladder.md` for its `quote-build` skill.